**Questions and answers: native parsers by manufacturer**

The instrument-data-to-allotrope skill (Bio-Research plugin, Anthropic's knowledge-work-plugins repository) lists instruments with native parsers in the allotropy library, each identified by a Vendor enum value. These answers cover its UV-Vis, plate reader, chromatography and electrophoresis categories.

**Which Thermo products are listed?** UV-Vis spectrophotometry has four: NanoDrop One (`THERMO_FISHER_NANODROP_ONE`; .csv, .xlsx), NanoDrop Eight (`THERMO_FISHER_NANODROP_EIGHT`; .tsv, .txt), NanoDrop 8000 (`THERMO_FISHER_NANODROP_8000`; .csv) and Genesys 30 (`THERMO_FISHER_GENESYS30`; .csv). Thermo SkanIt is a plate reader entry (`THERMO_SKANIT`; .xlsx), and Chromeleon is a chromatography entry (`THERMO_FISHER_CHROMELEON`; .xml).

**What does Agilent contribute?** Among plate readers, Gen5 (BioTek) is `AGILENT_GEN5` and Gen5 Image is `AGILENT_GEN5_IMAGE`, both .xlsx. ChemStation covers chromatography as `AGILENT_CHEMSTATION`, and TapeStation covers electrophoresis as `AGILENT_TAPESTATION`, both .csv.

**Are PerkinElmer and Revvity included?** PerkinElmer appears with the EnVision plate reader (`PERKIN_ELMER_ENVISION`) and the LabChip electrophoresis instrument (`PERKIN_ELMER_LABCHIP`). Revvity Kaleido is a plate reader entry, `REVVITY_KALEIDO`. All three use .csv.

**How many BMG entries are there?** There are two, both plate readers: BMG MARS (CLARIOstar), `BMG_MARS`, for .csv and .txt, and BMG LabTech Smart Control, `BMG_LABTECH_SMART_CONTROL`, for .csv.

**Who has a single entry in these categories?** Unchained Labs has Lunatic for UV-Vis (`UNCHAINED_LABS_LUNATIC`; .csv, .xlsx). Molecular Devices has SoftMax Pro (`MOLDEV_SOFTMAX_PRO`; .txt) and Tecan has Magellan (`TECAN_MAGELLAN`; .xlsx), both under plate readers, a category spanning multi-mode, absorbance and fluorescence. Waters has Empower for HPLC/LC chromatography (`WATERS_EMPOWER`; .xml).